**Questions about create, cancel, archive and delete permissions on Claude Platform on AWS**

Every action below is an AWS IAM action written with the prefix `aws-external-anthropic:`, and CloudTrail classifies each as a Data event (a data-plane operation).

*Does permission to send messages include token counting or batches?* No. `CreateInference` authorizes `POST /v1/messages`. `POST /v1/messages/count_tokens` needs `CountTokens`, and `POST /v1/messages/batches` needs `CreateBatchInference`.

*Can a role cancel batches without deleting them?* Yes. `CancelBatchInference` covers `POST /v1/messages/batches/{id}/cancel`, while `DeleteBatchInference` covers `DELETE /v1/messages/batches/{id}`. To find batches through `GET /v1/messages/batches`, add `ListBatchInferences`.

*Is archiving a Claude Managed Agents session the same permission as deleting it?* They are distinct. `POST /v1/sessions/{id}/archive` takes `ArchiveSession`, and `DELETE /v1/sessions/{id}` takes `DeleteSession`. On that same path, `GET` takes `GetSession` and `POST` takes `UpdateSession`. The collection `/v1/sessions` uses `CreateSession` for `POST` and `ListSessions` for `GET`.

*What does an upload-only role need?* `CreateFile` authorizes `POST /v1/files`. Listing (`GET /v1/files`) needs `ListFiles`, and `DELETE /v1/files/{id}` needs `DeleteFile`. Adding `GetFile` opens both `GET /v1/files/{id}` and the download at `GET /v1/files/{id}/content`.

*Which `POST` on user profiles needs which action?* There are three. `POST /v1/user_profiles` needs `CreateUserProfile`, `POST /v1/user_profiles/{id}` needs `UpdateUserProfile`, and `POST /v1/user_profiles/{id}/enrollment_url` needs `CreateUserProfileEnrollmentUrl`. `ListUserProfiles` authorizes `GET /v1/user_profiles`, and `GetUserProfile` and `DeleteUserProfile` authorize `GET` and `DELETE` on `/v1/user_profiles/{id}`.